Sybill, a sales plugin in the Claude marketplace, is described in its listing as bringing scattered sales information together. In the listing's words, Sybill "unifies the fragmented signals across calls, emails, and CRM into a single coherent picture that Claude can reason over." CRM stands for customer relationship management. The three origins of the signals named in that sentence are calls, emails and the CRM.